Mei types a request to fix a failing test and waits. Her company's machine has clearly accepted the session, yet no reply comes. The network team says that outbound traffic looks fine and that requests from that machine are succeeding.

Mei's session runs in a Claude Code self-hosted environment, a public beta on Team and Enterprise plans in which runners inside the company network serve cloud sessions. If a runner picks up a session, Claude never answers the first message, and the runners reach `api.anthropic.com` through a proxy, the proxy may be the cause.

Anthropic sends a session its messages over one streaming response that stays open. A proxy that buffers that response, or ends it before passing anything on, keeps the first message from arriving. Other requests from the session still succeed, which explains why the traffic looks healthy. The fix is to change how the proxy handles that stream.